**Sending Claude a request from code**

An application that needs an answer from Claude doesn't type into a chat window. It sends an API request and receives a structured response that the program can read. With the Claude SDK, the call that does this is `messages.create`. A developer who is moving from chat to the Claude Platform makes this call first: the Claude Platform 101 course demonstrates it with the TypeScript SDK before turning to model choice and the agent loop.